# How to count tokens for a Claude API request with a system prompt and a tool

Use `POST /v1/messages/count_tokens` to size a full request without creating a Message. The count covers tools, images, and documents as well as text.

**1. Add the system prompt.** A system prompt gives Claude context and instructions, such as a goal or a role. Put it in the top-level `system` parameter, as a string or as an array of TextBlockParam.

**2. Define client tools.** A client tool is one that your own code runs. Its entry in `tools` has a `name`, a `description` (optional, but strongly recommended), and an `input_schema`, the JSON schema for the `input` that the model produces in `tool_use` blocks. Server tools, such as the web search tool, are the other type, and each behaves in its own way.

```json
{
  "model": "claude-opus-5-5",
  "system": "You are a market data assistant.",
  "messages": [{"role": "user", "content": "What's the S&P 500 at today?"}],
  "tools": [{
    "name": "get_stock_price",
    "description": "Get the current stock price for a given ticker symbol.",
    "input_schema": {
      "type": "object",
      "properties": {"ticker": {"type": "string"}},
      "required": ["ticker"]
    }
  }]
}
```

**3. Add optional settings.** The `thinking` parameter takes `{"type": "adaptive"}`, where Claude chooses when and how much to think, or `{"type": "enabled"}`, manual extended thinking with a `budget_tokens` of 1,024 or more. Thinking tokens count toward the `max_tokens` limit. The accepted `type` values, and the behavior when `thinking` is omitted, vary by model. A top-level `cache_control` value (CacheControlEphemeral or null) automatically places a cache_control marker on the request's last cacheable block.

**4. Read the result.** The `input_tokens` field of the response holds the total.